**Q: I ran my Claude API eval with and without a prompt block, and the scores were identical. Can I tell my team the two prompts behave the same?**

You can tell them the prompts tied on that metric. A tie in a prompt ablation is metric-relative: it holds for the measure you compared and may not hold for others.

One measured two-cell ablation shows this. It compared a cleaned prompt opener with the same opener plus a forced-reasoning block. The cells tied exactly on the held quality gate (the quality criterion kept fixed during the cost search), yet the partial-credit diagnostic, a score that counts partly correct work, still moved. When you report your result, name the metric that tied and mention any secondary measure that shifted.